**Worked example: Claude Code at a hypothetical game studio**

Consider an imagined studio whose game engine includes large binary assets and whose codebase receives contributions from non-engineers. Its engineers picked up Claude Code on their own. Each group wrote its own CLAUDE.md files, which are context files that Claude reads automatically, and several groups built skills, which are packaged instructions for specific task types. Anthropic's article "How Claude Code works in large codebases," dated May 14, 2026, helps to sort out this situation.

**First, classify the environment.** Anthropic lists game engines with large binary assets, environments with unconventional version control, and non-engineers contributing to the codebase as non-traditional setups that require additional configuration work. The studio matches two of the three. Because Anthropic's guidance assumes a conventional setup, the studio should plan for that extra work.

**Second, diagnose the adoption pattern.** The engineers' independent uptake is bottoms-up adoption. Anthropic says that it generates enthusiasm but can fragment when nobody centralizes what works. If no one takes on that job, the expected result is that knowledge stays tribal and adoption plateaus.

**Third, choose the remedy.** An individual or a team needs to assemble and evangelize the right conventions. For the studio, that could mean turning the scattered files into a standardized CLAUDE.md hierarchy, or selecting a curated set of skills and plugins. A plugin bundles skills, hooks and MCP configurations.

**Fourth, find a home for the work.** Anthropic observes that teams managing Claude Code tooling and adoption tend to sit under developer experience or developer productivity, typically the function that onboards new engineers and builds developer tooling. If the studio has such a function, placing the work there would follow that tendency.